Adobe CX Enterprise Coworker's listing in the Claude marketplace includes a "Personal Data" notice addressed to users. It reads: "If you include personal data in your prompts, only add what's necessary and only if you have the right to use it." The advice therefore sets two conditions, necessity and the right to use the data.